Scaffolding a pipeline project, gating a change, resuming a run, executing a pipeline, printing status, verifying claims and checking a document against a checklist are the jobs of `vouch-init`, `vouch-promote`, `vouch-resume`, `vouch-run`, `vouch-status`, `vouch-verify` and `vouch-witness`, in that order. A separate group covers testing claim objects (`vouch-adversary`), comparing two candidates (`vouch-judge`) and executing a single stage (`vouch-stage`). All ten ship in Vouch, a Claude marketplace plugin.